Claude versus other LLMs is a choice that Anthropic's customer support agent guide addresses with several considerations, two of which concern conversation itself. One applies if you prioritize natural, nuanced conversation: Claude's language understanding allows context-aware exchanges that feel more human-like. The other applies if you often receive complex and open-ended queries: Claude covers a wide range of topics without scripted responses or extensive programming of permutations of user utterances.